**How to start pulling usage and cost data from the Claude Enterprise Analytics API**

These steps apply to the token usage and USD cost endpoints of the Claude Enterprise Analytics API, which were in public beta as of May 7, 2026.

1. **Check the organization's plan.** The endpoints are in beta for Claude Enterprise organizations on consumption plans. If the organization is on a seat-based plan, the cost data only covers extra usage.

2. **Have the Primary Owner turn on access.** The Primary Owner of the organization does this at `claude.ai/admin-settings/api-access`.

3. **Have the Primary Owner create a key.** The key is created with the following scope, which is the permission attached to it:

   ```
   read:analytics
   ```

4. **Pick the endpoints that answer the question at hand.** For tokens and cost broken down by user, call `user_usage_report` and `user_cost_report`. For totals over time, call `usage_report` and `cost_report`.

An admin who wants these reports but is not the Primary Owner should plan for steps 2 and 3, since Anthropic assigns both turning on access and creating the key to the Primary Owner. Once the key exists, the remaining choice is between the by-user pair of endpoints and the over-time pair.